**Decision guide: applying binder-gauntlet in different situations**

The binder-gauntlet skill in the anthropics/life-sciences repository directs Claude through binding-validation checks (Part A), developability checks (Part B) and reporting (Part C) for de novo designed protein binders. These are its answers to four common situations.

*The design campaign is already over and the skill has only just been found.* Run the checks in the listed order on the final set of designs. Then say in the dossier that the skill was applied post hoc, meaning after the fact.

*Time is short and something has to come first.* Begin with A3, the controls. If a new protocol is introduced later, pass the controls through that one too.

*Time is short and something has to wait.* The time-short order of work leaves five items until just before the write-up: pose persistence (A10), physics-lite interface metrics (A11), protease exposure (B5), stability proxies (B6) and immunogenicity (B9). The write-up follows them, and time must always remain for dossier topic (9), "not checked and why".

*The results need to line up with an existing table of designs.* Part C calls for two outputs. One is a markdown dossier on nine topics, written from the template references/dossier-template.md. The other is one per-design CSV keyed by the binder sequence, a choice that lets each row be joined to whatever table lists the designs.